**Q: I set `toolPolicy` to `allow` on a managed MCP tool, so why does Claude still prompt in Code sessions?**

In local Code sessions and Code sessions on an SSH host, `allow` doesn't pre-approve the tool. Claude Desktop on 3P translates the other per-tool `toolPolicy` values on each `managedMcpServers` server into Claude Code rules against the `mcp__<server>__<tool>` names: `blocked` becomes a `permissions.deny` rule, and `ask` becomes a `permissions.ask` rule.

The key also sets `strictPluginOnlyCustomization` to `["mcp"]` if at least one entry isn't `policy-only`, so the session doesn't load MCP servers that users define on Claude Code's side. These rules arrive as managed policy, which a separately deployed Claude Code policy can replace.